**`mode` in Claude Code's `sandbox.credentials.files`**

Every entry in this array of protected credential files has a `mode`. `"deny"` blocks reads of the path inside the sandbox. `"mask"` depends on the platform. On Linux and WSL2, sandboxed commands read a sentinel copy of the file, meaning one with a placeholder in place of the secret, and the sandbox proxy substitutes the real value on outbound requests. On macOS the file is unreadable inside the sandbox: with filesystem isolation on, Claude Code applies the `mask` entry as `deny` before the `extract` or `decode` fields run.